Tool settings for a Claude Managed Agents (beta) agent come at two levels in Java: defaults for the toolset as a whole, and settings for single tools. Defaults are supplied with `.defaultConfig(...)`. Per-tool settings take one `.addConfig(...)` call per tool, so configuring `web_fetch` and `web_search` means two calls. Both methods are on the builder of `BetaManagedAgentsAgentToolset20260401Params`, and the finished toolset reaches the agent through `.addTool(...)`.

```java
// defaults is a built BetaManagedAgentsAgentToolsetDefaultConfigParams
var toolset = BetaManagedAgentsAgentToolset20260401Params.builder()
    .defaultConfig(defaults)
    .addConfig(BetaManagedAgentsWebFetchToolConfigParams.builder().enabled(false).build())
    .addConfig(BetaManagedAgentsWebSearchToolConfigParams.builder().enabled(false).build())
    .build();
// then, on AgentCreateParams.builder(): .addTool(toolset)
```